"The upload succeeded and the version is live, so why can nobody see it?" A developer at an architecture firm asks this after publishing a drawing-checklist plugin from a script.

In the Plugins API for Claude Enterprise, serving and availability are separate. The served version determines which build members get. Installation settings determine who can use the plugin. Serving a version leaves the second question untouched.

When a plugin is created through the API, it inherits the default installation setting of its marketplace. That default is `not_available` unless someone has set one, which explains the invisible plugin. The developer can confirm this on the plugin object, where `organization_installation_preference` holds the organization-wide value and `organization_installation_preference_inherited` says whether it comes from the marketplace. To open access, set a value with `POST /v1/organizations/plugins/{plugin_id}/installation_settings/{target}`, for the whole organization or for one group.